**Why is there an empty `thinking` block right where Claude should have explained its next step? I suspect my parser.**

Your parser is probably fine. On the Messages API, some Claude models can return text written before a tool call as a `thinking` block instead of a `text` block. On those models, the default `thinking.display` setting leaves that block empty, so you receive the block with nothing to read in it.

This applies to any tool call, including `wait`, the tool Claude calls with async tools when it has nothing else to do or say until a slow result arrives. A sentence like "The build has started" placed just before `wait` can therefore be invisible to code that reads only `text` blocks. Anthropic's Thinking docs list the affected models and settings under "Progress updates between tool calls".